**Small continue requests still depend on earlier files**

A continue request on the Claude Messages API carries only the messages added since the last response, so a file from an early turn is no longer visible in the request body. The conversation still needs it. The server's stored history points to files by reference, which is how message threads (beta header `message-threads-2026-08-12`, request field `thread`) handle them. Keep each file the conversation uses available, and don't treat a file as finished just because the first request that mentioned it succeeded.